Four to six risks specific to the company, three to four from its industry or market, two to three financial ones and two to three macroeconomic ones: these counts set how many risks an analyst draft describes under each of four headings. Company-specific risks get the largest allowance, and the financial and macroeconomic groups share the smallest. The grouping belongs to the Risk Assessment section of the Task 1 Company Research report, as specified by the initiating-coverage skill in the equity-research plugin of Anthropic's `anthropics/financial-services` GitHub repository.